Claude Tag sessions can run in Claude Code self-hosted environments, the Team and Enterprise public beta that executes cloud sessions on an organization's infrastructure. One restriction applies: Claude can use Claude Tag bundles in those sessions only through a self-hosted Agent Proxy. That proxy runs in your network and adds saved credentials to sessions' requests. It is in public beta and sends request details to Anthropic.